Owner access (beta) is turned on in the Claude Enterprise custom role editor, and it gives the role all the admin permissions of an Owner. The steps are:

1. Go to Organization settings > Roles.
2. Open the role to edit, or click "Add role" to create one.
3. On the Permissions tab, turn on Owner access.
4. Click "Save role."

Owners, Primary Owners, and custom roles with Identity & Access set to "Can manage" can do this. It applies only to users set to "Custom" in a group assigned to the role.